At a car dealership software company, everything is written in C#. The team plans a sales assistant that recalls each buyer's preferences between conversations, with its tools executing on company servers.

Memory stores in Claude Managed Agents (beta) cover the recall, but a self-hosted sandbox (a container the company operates for tool execution) limits how they can be used. Two things need checking first.

The first is the platform. Memory stores in self-hosted sandboxes are not available on Claude Platform on AWS or on Claude Models on Google Cloud (Anthropic managed).

The second is the worker, the process that claims sessions and executes tools. The C#, Java, PHP, Ruby and Rust SDKs do not mount stores, and neither does the `ant` CLI worker. The team therefore writes the worker with the Python, TypeScript or Go SDK, whose `EnvironmentWorker` downloads a working copy of each store and syncs it.